Skills and instructions placed in a new plugin get used by Claude when they match the task at hand or when you pick a skill yourself. Building such a plugin, with the same skills and instructions as the original, is how you recreate a Specialist from the old Claude Science desktop app now that Claude Science has moved into Claude.